**A custom tool that outlasts the moment Claude needs a reply**

Suppose a custom tool on the Claude API takes a long time, yet the assistant message calling it must be answered by the very next message. Your code can send an initial answer before the work completes and follow up with the actual output in a later `tool_result` block, placed in a later message. This is how tool calls are made async, and the optional `tool_result` field that enables it is `status`; the request and the loop need additional async handling as well.